**A job queue that may deliver twice**

A developer at a bike-share operator triggers Claude sign-outs from a job queue that sometimes runs the same job twice. He has begun building a table to block duplicates, and he is unsure what to do after one call returned 503.

The table is unnecessary, because the beta Claude Enterprise Admin API request `POST /v1/organizations/users/{user_id}/sign_out` is safe to retry. A request that finds nothing left to end still returns 200. A second request also ends any session, trusted device, or OAuth token that the person gained since the first, so a member who signed back in between the two runs is signed out again.

A 503 means that a service the request needs is temporarily unavailable. What the request already ended stays ended, and sending it again ends the rest. The worker can simply requeue the job on 503.